**Q: I'm new to the Anthropic Rust SDK and I can't find the admin stuff on the client. Where do I manage users, invites and workspaces for my organization?**

They live in the beta namespace, under `client.beta().organization()`. From there you reach invites, users, workspaces, service accounts, external storage, the workspaces of a federation rule, and data controls for Google projects. All of these methods call endpoints whose paths begin with `/v1/organizations/`.

The calling pattern is the same throughout: a method takes one typed params struct, and awaiting the call gives you that method's return type. Listing users, for example, takes `UserListParams` and returns `Page<BetaOrganizationUser>`:

```rust
// params: UserListParams
// GET /v1/organizations/users -> Page<BetaOrganizationUser>
client.beta().organization().users().list(params).await
```